A sommelier app fills its header with the name of the model as soon as a stream opens. The developer always requests `claude-sonnet-5-6`, so seeing another name appear before a single word of text looked like a bug in the app's state handling.

The app uses server-side fallback, the Claude API beta (header `server-side-fallback-2026-07-01`) in which a refused request is retried on another model within the same call. Under this feature, the `message_start` event can name either model. It already names the fallback model in two cases: when the refusal came before any output, and when sticky routing is in effect.

The header should therefore show `event.message.model` (in Python) as received, and the code should not assume that it equals the requested model. If a `fallback` content block starts later in the stream, the name is replaced with that block's `to.model`.